**AWS SigV4 for Archive Agent on Claude Platform on AWS**

AWS SigV4 is the authentication method in the Claude Platform on AWS example for Archive Agent, the beta endpoint that archives a Managed Agents agent. It takes the place of the bearer API key that the `api.anthropic.com` example sends. Three curl arguments supply it:

```bash
--aws-sigv4 "aws:amz:$AWS_REGION:aws-external-anthropic" \
--user "$AWS_ACCESS_KEY_ID:$AWS_SECRET_ACCESS_KEY" \
-H "x-amz-security-token: $AWS_SESSION_TOKEN"
```